One comparison reveals whether Anthropic has added or dropped companies from the list used to check end customers for zero data retention (ZDR) on Claude Platform. Repeat the opening request of the list's API download, then set the ID next to the one you stored earlier. If the two don't match, fetch the new file. The check works because each change is published as a separate version of the ZDR eligibility list, identified by an `elst_` ID.